**My pipeline breaks if the PDF from Claude's code execution tool doesn't come back. Claude can see the returned file IDs and check for itself, right?**

No. The `content` list of a Bash result, which holds the `file_id` entries for captured files, goes to your application and is not given to Claude. The tool's description does instruct Claude to share files by copying them into `$OUTPUT_DIR`, the per-command output directory. When your application needs the file, make the step explicit: prompt Claude to copy it there and list the directory within one command.

```bash
python /tmp/make_report.py && cp /tmp/report.pdf "$OUTPUT_DIR/" && ls "$OUTPUT_DIR"
```

The `ls` output then confirms the capture. A listing in a later command would not work, because each `bash_code_execution` call starts with a new, empty directory.